Writing a runbook for a solar-panel quoting tool, Hana has to explain how teammates manage trace forwarding from a terminal. The tool uses Claude Models on Google Cloud (Anthropic managed). Some teammates prefer cURL, and others use Anthropic's `ant` CLI.

Both groups manage telemetry destinations, which tell Claude where to deliver OpenTelemetry spans, and both authenticate with Google Cloud credentials. The details differ by tool:

- **cURL and other HTTP requests:** use the base URL for organization-level routes, the one that ends in `/claudeOrganization/invoke`.
- **The `ant` CLI:** don't sign in with `ant auth login`, and clear CLI credentials such as `--profile` and `ANTHROPIC_API_KEY`.

Google Cloud credentials also work with the Anthropic SDK. On this platform the IAM role sets what each person can do: `roles/claude.admin` can add and change destinations, while `roles/claude.user` can view them with the API.